**Q: Where does fallback credit show up? I can't find a credit field in my server-side fallback response.**

It appears in the cache counts. With server-side fallback (Claude API beta, header `server-side-fallback-2026-07-01`), which retries a refused request on another model, the API applies fallback credit on your behalf. Look at the fallback attempt's entry in `usage.iterations`, the per-attempt usage record: the credit shows there as cache reads (`cache_read_input_tokens`) in place of cache writes (`cache_creation_input_tokens`). Two caveats apply. The credit can be zero, so an entry with no cache reads is possible. And a turn served by sticky routing, which skips the first model when you keep `fallbacks` on later turns, receives no credit at all.